**At what file size does the hillclimb report stop embedding attachments?**

Around 2 MB. When the full report for a `/claude-api hillclimb` eval is built, an attachment under roughly that size is inlined into `report.html`. A bigger file isn't embedded and remains a download link, which keeps the report from ballooning. The figure is approximate, so don't treat it as an exact byte limit. A small screenshot attached as `image` will therefore be embedded, while a much larger PDF attached to the same case is offered as a link. The cutoff concerns the full report only, since the lite report renders no attachments and its users open files from their `ref` paths.